**Onboarding memo: Cowork projects in an organization with its own model provider**

This memo is for staff of an organization that deploys Claude Desktop with its own model provider. The behavior described depends on that kind of deployment. A Cowork project is a bundle of folders, instructions and memory for a recurring area of work.

Your list may already hold ready-made projects that the organization added. Each one is your own copy, which you may change, archive or delete. Two consequences matter before you edit. Deleting is final, because a deleted copy doesn't come back. Changing the name, description or instructions also has a cost, because the organization's later changes reach your copy only while you haven't changed those three.

The model you pick in a project is remembered there. Tasks that you start on the project's page begin on it, while your other tasks and chats stay on the models they have.

Claude's memory is built from what you tell it, not from its own findings. It is told to hold back private details, for example your health, your pay or a card number, unless you ask it to save them. Once it has such a detail, telling it that the detail changed makes it update the entry. A request to forget something can lead Claude to delete the memory holding it permanently. When you ask from inside a project, only that project's memory can be deleted from.

To return to an earlier conversation, use a chat or task on your computer. Ask Claude for a link to a chat that it found, and selecting the link opens that chat.